Personal keys carry their owner's identity to the Claude API. This type of Developer API key acts as you and has your roles. It works either in one workspace or in the workspaces where your role allows API use. Its lifetime follows your membership: once you leave the organization, or once you are removed from it, the personal key stops working.